**I ported the orchestration mode example from Python to PHP and `MAX_CONCURRENT` does nothing. Broken?**

If you followed Anthropic's PHP port, that is expected: it runs sequentially and ignores `MAX_CONCURRENT`. In the Python version of this Claude API example, two separate limits shape the fan-out to subagents. `MAX_TOTAL_SUBTASKS` caps how many subtasks the model may queue in one call to the Workflow tool, 200 in a normal run. `MAX_CONCURRENT` caps how many subagents run at the same moment, and it is 10.

```python
MAX_CONCURRENT = 10
MAX_TOTAL_SUBTASKS = 2 if DOC_TEST_MODE else 200
```

Keeping them apart allows a large backlog to be planned without launching all of it at once. `DOC_TEST_MODE` is for the automated docs harness and stays unset in real runs.